# Briefing: why Anthropic piloted Claude in Chrome

**What was announced.** On August 25, 2025, Anthropic began piloting Claude in Chrome, an extension that lets trusted users tell Claude to act for them within the Chrome browser. The start was deliberately limited: 1,000 Max plan users, drawn from a waitlist, with access to widen gradually as Anthropic developed stronger safety measures.

**The case for building it.** Anthropic had spent the preceding months connecting Claude to calendars, documents and other software, and described direct browser work as the next logical step. It said it views browser-using AI as inevitable. A great deal of work takes place in browsers, so letting Claude see what a user is looking at, click buttons and fill forms would, in Anthropic's view, make it substantially more useful.

**Internal evidence.** Within the company, early versions had produced what Anthropic called appreciable improvements in five kinds of work: managing calendars, scheduling meetings, drafting email responses, handling routine expense reports and testing new website features.

**The case for starting small.** Anthropic said browser-using AI brings safety and security challenges that need stronger safeguards. It looked to trusted partners for real-world feedback on uses, shortcomings and safety issues. That feedback was meant to help it build robust classifiers and teach future models to avoid undesirable behaviors.

**Timing and wider benefit.** Browser-using agents powered by frontier models were already appearing, which Anthropic said made the safety work especially urgent. It expected that solving these challenges would better protect Claude users, and it wanted to share what it learned with anyone building a browser-using agent on its API.